**Do I have to handle cursors by hand to walk an agent's Claude Managed Agents sessions in Python, or can I just loop?**

For forward-only traversal you can loop, because the page object is directly iterable. Cursors are for moving one page at a time or going back. In the Python SDK, `client.beta.sessions.list` (Claude Managed Agents is in beta) filters by `agent_id` and returns a page with `.data`, `.next_page` and `.prev_page`. `.prev_page` is `None` on the first page, and `.next_page` is `None` on the last.

```python
first_page = client.beta.sessions.list(limit=1, agent_id=agent.id)
for listed_session in first_page:
    print(listed_session.id)

second_page = client.beta.sessions.list(
    limit=1, agent_id=agent.id, page=first_page.next_page
)
previous_page = client.beta.sessions.list(
    limit=1, agent_id=agent.id, page=second_page.prev_page
)
```